**Q: Our chart-reading pipeline still uses a prompt written for an earlier Claude model. What should change for Claude Opus 5?**

Start by re-validating any vision workarounds in that prompt. Claude Opus 5 is strong at understanding charts, documents and diagrams, and at visually replicating UIs and frontends, so adjustments tuned for prior models might no longer be needed. Test with and without them before deciding.

Next, look at tooling. Claude Opus 5's vision performance is strongest when it has tools that let it analyze iteratively, crop, and visually verify its work, for example cropping to a crowded legend and checking its reading. If you are weighing where to spend, tool use is a more cost-effective lever than thinking alone.